The bolta-checks skill, part of the "Bolta for Social Media checks" plugin in the Claude plugin marketplace, states when it should be used. Its description says to use it when Claude is about to call a Bolta tool that performs actions such as posting, replying, reacting, approving, scheduling, turning a post down or deleting. The trigger comes ahead of the tool call, and at that point the skill has Claude ask the user before any Bolta action that is public, approved, turned down or final.